**Briefing: the monday.com plugin for Claude Cowork**

*What it is.* The Claude plugin marketplace carries an entry named monday.com at claude.com/marketplace/plugins/monday-com. The listing describes it as "The official monday.com plugin for Claude Cowork." Its purpose is to let a Cowork user work with monday.com from inside a conversation.

*What it manages.* The plugin handles four kinds of monday.com objects:

- boards
- items
- docs
- forms

*Where it works.* The listing's summary names five areas of monday.com in which those objects can be managed: work management, CRM, dev, service and campaigns. The longer description further down the same listing repeats four of them (work management, CRM, dev and service), and campaigns appears only in the summary.

*What access it has.* The summary closes with the sentence "Full read and write access via OAuth." Read access means that the plugin can retrieve what is already in monday.com, and write access means that it can also create and change content there. OAuth is the authorization method that secures the connection between Claude Cowork and monday.com, and the listing mentions it twice, once in the summary and once in the phrase "secured with OAuth."

*In short.* This is monday.com's official plugin for Claude Cowork. It covers boards, items, docs and forms in five areas, and it can both look at that work and edit it.